An administrator preparing build machines and laptops for Claude Code has three items on her checklist: keep machines on the company's chosen API providers, accept settings only from the company's own organizations, and handle a self-hosted runner where login is restricted.

Claude Code has one setting for each item:

- `allowedProviders` limits which API providers a machine may use.
- `allowedAdminConsoleOrgUUIDs` lists the Enterprise Admin Console organizations whose settings a machine accepts.
- `allowNestedModelAccessUnderForceLogin` allows the `--nested-model-access` flag on a self-hosted runner host that restricts login.

All three belong to the authentication and providers group, and all three have the scope `Managed`. They go only in the settings her organization deploys, never in a developer's `~/.claude/settings.json` or a repository's `.claude/settings.json`.